# Code review: a usage report script for Google Cloud (Anthropic managed)

A teammate submitted this draft to call Get Messages Usage Report, the legacy Usage and Cost API endpoint for Messages API usage, on Google Cloud (Anthropic managed):

```bash
curl https://claude.googleapis.com/v1/organizations/usage_report/messages \
    -H 'anthropic-version: 2026-10-21' \
    -H "Authorization: Bearer $ANTHROPIC_API_KEY" \
    -d 'starting_at=2024-10-30T23:58:27.427722Z'
```

**The path is incomplete.** The host is right, but the segment `/v1/projects/$ANTHROPIC_GOOGLE_CLOUD_PROJECT/locations/global/claudeOrganization/invoke` has to come before `/v1/organizations/usage_report/messages`. That segment identifies the Google Cloud project and the `global` location.

**The credential is the wrong kind.** An Anthropic API key goes with `api.anthropic.com`. On this platform the call authenticates with a Google access token from `gcloud auth application-default print-access-token`. The `anthropic-version: 2026-10-21` header is correct and should stay.

**The `-G` flag is missing.** The endpoint is a GET, and `starting_at` is a query parameter. Pairing `-G` with `-d` makes curl send it that way. The value itself is fine, since `2024-10-30T23:58:27.427722Z` is an RFC 3339 timestamp.

The corrected command:

```bash
curl -G https://claude.googleapis.com/v1/projects/$ANTHROPIC_GOOGLE_CLOUD_PROJECT/locations/global/claudeOrganization/invoke/v1/organizations/usage_report/messages \
    -H 'anthropic-version: 2026-10-21' \
    -H "Authorization: Bearer $(gcloud auth application-default print-access-token)" \
    -d 'starting_at=2024-10-30T23:58:27.427722Z'
```

**A question before merging.** If this script starts a new integration, it should target `GET /v1/organizations/analytics/usage` in the Usage and Cost Analytics API, which new integrations are meant to use in place of the legacy endpoint.